**My budget workbook has a dozen tabs, a few broken formulas, and a blank template my manager wants filled in. How much of that can Claude for Excel handle?**

Each of those jobs is within what it does. Claude for Excel, the Claude add-in for Excel on Pro, Max, Team, and Enterprise plans, works across multi-tab workbooks, so you aren't limited to one sheet. For the broken formulas, it can identify errors, find their root causes, and resolve them. You might ask, "Find the source of the #REF! error in the summary tab." For your manager's template, it can populate an existing template, and it can also generate a new spreadsheet model if you would rather start fresh.